The beta user profiles resource was reworked in version 2.17.0 of Anthropic's `ant` CLI, released on 2026-12-07. It stopped sending a beta value by default and took on the same fields as the generally available resource, with `policy_attestations` in addition. The enrollment URL method stayed. New in the release were eligibility list methods (list, retrieve and download), the fields `programs`, `enforcement_status` and `enforcement_actions`, and a filter on enforcement status when listing.